**I'm sketching routes for my first FHIR service. Which HTTP method and path go with creating, reading, changing and removing a resource, and do any have special status codes?**

The fhir-developer skill in Anthropic's Claude for Healthcare plugin lays out those four operations like this, where `[ResourceType]` stands for a type such as Patient and `[id]` for the resource's id:

```
POST   /[ResourceType]              # Create (returns 201 + Location header)
GET    /[ResourceType]/[id]         # Read
PUT    /[ResourceType]/[id]         # Update
DELETE /[ResourceType]/[id]         # Delete (returns 204)
```

Create is the only one of the four without an id in the path, and it returns 201 along with a `Location` header. Delete returns 204. The skill's status code table gives `200 OK` for a successful read or update.